**Options for a zero-retention organization that wants Claude Fable 5.1**

An organization on legacy zero data retention (Legacy ZDR) has three routes to Claude Fable 5.1. It can accept 30-day retention in one workspace. If it qualifies, it can set up Enterprise Frontier Safeguards (EFS ZDR, in beta), keeping protected health information out of any workspace that uses EFS. Or it can remain on Legacy ZDR under the rule for that model, which for Claude Fable 5.1 means express authorization by Anthropic. These three routes exist for every Covered Model, the designation for Claude models that require 30-day retention unless the organization qualifies for zero data retention.